Bringing up two Zoom Rivet clients in one app follows a set order in the Multi-Client Pattern example of the Zoom plugin's rivet-sdk skill. An async function constructs the chatbot and Team Chat clients, then registers the chatbot's slash-command handlers, and only afterwards launches the clients. Team Chat goes first and the chatbot follows, so the function closes with two awaited `start()` calls:

```javascript
  await teamchatClient.start();
  await chatbotClient.start();
})();
```